**Why appending the instruction saved nothing**

A screenwriting tool holds a long script discussion and adds new direction at the end of the chat rather than rewriting its opening prompt. Input charges still cover the whole conversation on every request.

The requests have no `cache_control` field. Prompt caching in the Claude Messages API is opt-in: without `cache_control`, either the automatic top-level form or an explicit breakpoint, nothing is stored, and each request is billed the regular input token price for the full conversation. In the Python SDK, automatic caching is one argument to `client.messages.create`:

```python
cache_control={"type": "ephemeral"},
```

Once caching is on, a mid-conversation system message (a `"role": "system"` entry appended to `messages`, on supported models such as `claude-opus-5-6`) pays off. The cached turns remain byte-identical, so the request with the new direction reads them from cache rather than processing them again. The conversation must also reach the minimum cacheable prompt length.